**Invocation settings of the `zoom-general` skill**

The `zoom-general` skill of the partner-built Zoom plugin, in Anthropic's knowledge-work-plugins repository, declares `user-invocable: false` in its frontmatter, the metadata block at the top of its `SKILL.md` file. The same block lists trigger phrases that describe broad or cross-product Zoom questions:

```yaml
user-invocable: false
triggers:
  - "zoom integration"
  - "getting started"
  - "which zoom sdk"
  - "zoom platform"
  - "choose zoom api"
  - "zoom scopes"
  - "marketplace"
  - "cross-product"
  - "apis vs mcp"
  - "api vs mcp"
```